Three paragraphs of prose describe a trial's mid-study checks, and a regulatory affairs specialist finds that reviewers keep losing track of which stopping rule applies at which point. The template in Anthropic's clinical-trial-protocol skill, part of the anthropics/healthcare repository, puts the interim analysis plan in a table with one row per look at the data:

| Analysis | Timing | Info Fraction | Efficacy Boundary | Futility Boundary | Alpha Spent |
|---|---|---|---|---|---|

Its example rows are Interim 1 at 50%, Interim 2 at 75% and Final at 100%, with information fractions of 0.50, 0.75 and 1.00. Because the data are examined more than once, confidence intervals and p-values are adjusted for multiple looks, and estimates are adjusted for early stopping bias if applicable. If the trial stops early, the report gives the reason, the results and the analyses conducted.